A team lead keeps a shared file of MCP server definitions in version control. She wants colleagues to test against it in a browser without stray edits showing up in their commits.

Launching the MCP Inspector web client with `--config <path>` fits. The server list comes from that file, read-only: the Inspector never writes to it or seeds it, and the list on the Servers screen is not editable.

One colleague only needs a quick look at a single build. He can pass `--server-url <url>` or a positional command:

```bash
npx @modelcontextprotocol/inspector node build/index.js
```

Either gives one ad-hoc server held in memory, and that list is not editable either. Anyone who does need to add or change servers launches with `mcp-inspector --web` or `--catalog <path>` instead, both of which give an editable list.